**`claude --debug` for misspelled subagent fields**

`claude --debug` helps locate a misspelled top-level frontmatter field in a Claude Code subagent that loaded. Run it in your shell:

```bash
claude --debug
```

Then open the debug log at `~/.claude/debug/<session-id>.txt` and search for `does not recognize or apply`. This check requires Claude Code v2.1.296 or later. It is useful because Claude Code otherwise ignores unrecognized fields without reporting an error.